After a reload or a restart, or when picked from session history, a VS Code session that the user had placed in plan mode comes back in plan mode, as of Claude Code 2.1.335. Users who would rather have session list entries open in the editor group that is active, not in a new group, got a setting for that in the same version: `claudeCode.openSessionsInActiveGroup`.